**Stopping a deploy or payment from running too early**

A deploy, refund, or payment can be requested before its approval exists, because Claude doesn't pause while an async tool call on the Claude API is still running. Trusting Claude to interpret a tool result and wait is therefore not enough protection. The required approval or check belongs somewhere that can refuse the step regardless of what the conversation says. That place is the application's own code, the primary defense for these steps.